**I want to add a moderation API to our Claude API pipeline. At what point should it run, and on which prompts?**

Run it before the request goes to Claude, and run it on every end-user prompt. Anthropic describes this as an advanced safeguard for Claude API deployments: a moderation API checks all end-user prompts ahead of sending them to Claude, to ensure that they are not harmful.

A check like this is a moderation layer in your own application. Separately, Anthropic runs real-time safeguards on API inputs and outputs by default, with no opt-in filter to enable.